`AnthropicClientImpl` and `AnthropicClientAsyncImpl` are the client implementation classes of the Anthropic Java SDK, and both can work with any HTTP client. They are the classes to construct when the SDK's default OkHttp-based client is replaced with a completely custom one. Before that step, the project swaps its `anthropic-java` dependency for `anthropic-java-core`, which contains the core SDK logic and does not depend on OkHttp. The developer then writes a class implementing the `HttpClient` interface and builds either implementation class with it to call the Claude API.